Back from a long holiday, a game developer types `claude`, sees a single message, and lands at the shell prompt again. She tries three more times with the same result and suspects a broken install.

The likelier cause is an expired sign-in. Her studio manages Claude Code from the Enterprise Admin Console, and a sign-in to such an organization lasts up to about a month. Once it ends, Claude Code prints a message beginning `Claude Code didn't start because your organization sign-in has ended` and exits.

Retrying changes nothing, since this repeats at each start until she takes one of three steps: sign in to the organization again, use her own account if the computer's managed settings allow it, or sign out. If those managed settings set `enforceAnthropicSignIn`, the key that requires the organization sign-in, the message names only signing in to the organization again.